`BetaAbstractComputerToolset20260801`, the beta base class for desktop drivers in the Anthropic Python SDK, has these tools for a subclass to override: `key`, `hold_key`, `type`, `cursor_position`, `mouse_move`, `left_mouse_down`, `left_mouse_up`, `left_click`, `left_click_drag`, `right_click`, `middle_click`, `double_click`, `triple_click`, `scroll`, `wait`, `screenshot` and `zoom`. Override the ones your backend supports. Any tool left without an override is sent to the API as `enabled: false`. An exception applies if you override the `execute` hook, which marks every tool as served.